**Q: Our MCP gateway has to fetch public keys to check agent tokens from self-hosted Claude Managed Agents. What does the URL it fetches from need to look like, and what do I put there?**

That address is the issuer URL. Give it the `https://` scheme, with no path and no trailing slash, such as `https://agents.example.com`, and pick a hostname you can keep. At the root of that hostname, serve the `issuer-files` directory that `./cma-server export-issuer -out issuer-files` produces, using the content type `application/json`. A static web host is enough. One address to rule out is the Managed Agents server's own: it doesn't serve the keys at the paths that receivers, meaning MCP servers and gateways, fetch.